A company that uses Claude on all three major clouds has three different kinds of ID to enter in Anthropic's Verification Portal. Its Microsoft Azure usage is identified by a subscription, its Google Cloud usage by a project, and its AWS usage by an account. By default the company can link 10 on each cloud, a limit shared among organizations that are linked together in the portal. Despite the different units, subscriptions, projects and accounts all go by one name once linked: linked cloud accounts.